**Q: How does a review from the product-legal launch-review skill wrap up? Does Claude tell me what to do next, or do I decide?**

You decide, from options that Claude lays out. The launch-review skill in Anthropic's claude-for-legal repository tells Claude to end with a next-steps decision tree, a set of branches for what could happen after the review. The tree is defined in the `## Outputs` section of CLAUDE.md, and the plugin keeps its configuration at `~/.claude/plugins/config/claude-for-legal/product-legal/CLAUDE.md`. Claude is instructed to customize the options to what the review just produced. The skill states the division of labor in one line: "The tree is the output; the lawyer picks."